**The example `main()` for the Zoom Meeting SDK for Windows**

The example `main()` in the partner-built Zoom plugin's Windows Meeting SDK skill begins with `CoInitialize(NULL)`, which initializes COM. It goes on to load configuration, initialize the SDK and authenticate it with a JWT. The Windows message loop runs next, dispatching SDK callbacks until the program exits. Shutdown cleans up the SDK first and calls `CoUninitialize()` last.

```cpp
int main() {
    CoInitialize(NULL);
    LoadConfig();
    InitMeetingSDK();
    AuthenticateSDK(sdk_jwt);
    // Windows message loop runs here
    CleanSDK();
    CoUninitialize();
    return 0;
}
```